List Plugin Shares, in the Claude Plugins API for Claude Enterprise organizations, can be called with curl as a `GET` request. `$PLUGIN_ID` holds the `plugin_`-prefixed ID of a member-owned Plugin, and `$ANTHROPIC_API_KEY` holds an accepted key, such as an Admin API key with the `read:plugins` scope, sent as a Bearer token.

```bash
curl https://api.anthropic.com/v1/organizations/plugins/$PLUGIN_ID/shares \
    -H 'anthropic-version: 2026-10-21' \
    -H "Authorization: Bearer $ANTHROPIC_API_KEY"
```